Fallback handling on Claude Models on Google Cloud (Anthropic managed) has a server-side route and an SDK route. The server-side route is the beta `fallbacks` field, and on Claude Sonnet 5.5 its `"default"` form is covered. A request may still come back with that field rejected. In that case, stop sending `fallbacks` and move the job to the SDK, whose component for it is `BetaRefusalFallbackMiddleware`.